Receiving video callbacks from the Zoom Meeting SDK takes a class that derives from the video event interface and a registration step that hands that object to the video controller. The Zoom plugin's sample fetches the controller from the meeting service through `GetMeetingVideoController()` and passes itself in with `SetEvent(this)`. The interface is `IMeetingVideoCtrlEvent`, and the sample class doing this is named `CameraControlManager`.

```cpp
class CameraControlManager : public IMeetingVideoCtrlEvent {
private:
    IMeetingVideoController* m_videoCtrl = nullptr;
public:
    void Initialize(IMeetingService* meetingService) {
        m_videoCtrl = meetingService->GetMeetingVideoController();
        if (m_videoCtrl) {
            m_videoCtrl->SetEvent(this);
        }
    }
};
```